**Q: I'm a tenant admin in Claude for Government. How do I enable a feature for one directory group in all our organizations, and make it exclusive to them?**

Work on the tenant Config page. For a simple value such as Code in Claude Desktop, turn it off for the tenant and on for the group. For a product switch that stays off until a level turns it on, such as Claude Code, leave it unset for the tenant and organizations, and turn it on for the group. Choose **Must use this value** for the group, which locks the setting so an organization's own value can't override it. Full exclusivity isn't available: locking the feature off for everyone else would hit the group too, so an organization can still enable it for its own members.